**Q: Our `PostToolUse` hook sometimes gets no output from slow commands in the Code tab. What's going on?**

The command probably moved to the background. On third-party deployments, Claude Desktop v19.39161.1 (December 17, 2026) changed Code tab commands where a hook or plugin reads results: a command can go to the background after a minute, and `PostToolUse` hooks then miss its output.

To stop all background work, set `CLAUDE_CODE_DISABLE_BACKGROUND_TASKS` to `1` under `env` in Claude Code's managed settings:

```json
{
  "env": { "CLAUDE_CODE_DISABLE_BACKGROUND_TASKS": "1" },
  "parentSettingsBehavior": "merge"
}
```

The `parentSettingsBehavior` line is needed when this is your first managed setting, because `"merge"` keeps Desktop's policy. For Windows computers where people use WSL sessions, also set `disableWslSessions` to `false` in machine policy.